Environment variables from the user's profile never reach a command that the Anthropic Sandbox Runtime (srt) starts in an MXC BaseContainer on Windows. What the child process does receive comes from three places: srt's own variables, the proxy settings, and a fixed set of Windows variables. This sealed environment is a known limitation of srt's experimental MXC backend.